Support staff at a job interview practice site keep asking why a user is limited and when the limit ends. The developer wants to show both in the admin panel.

On the Claude API, a user profile's `enforcement_actions` list holds its open enforcement actions. Each action has:

- `type`: `restriction` or `ban`
- `id`
- `reason`
- `opened_at`: a time
- `expires_at`: a time or `null`

Retrieve the profile with `GET /v1/user_profiles/{id}` and display `reason` and `expires_at`, handling the `null` case. The field is left out when the `anthropic-beta` header has `user-profiles-2026-09-04` or an earlier user profiles beta.

The list covers open actions only. After `user_profile.enforcement_action_resolved`, the resolved action is gone from it. That event belongs to organization webhooks (beta), and Anthropic doesn't send it because delivery isn't live.